**Reaching your organization's plugin library from the terminal**

To install plugins in Claude Code from your organization's plugin library, or from uploads you made on claude.ai, you don't supply a repository or URL. The catalog is identified by name. Two conditions apply: the terminal session must be one where plugins sync from your claude.ai account, and Claude Code must be v2.1.273 or newer. Under those conditions claude.ai can list such catalogs for you, and the feature is called adding a marketplace from claude.ai.